`bot.js` is the main program of the Agent Battle bot server in the anthropics/cwc-workshops repository. It runs the mineflayer bot, which connects to the Minecraft server under the name "claude". The same program serves an Express HTTP API on port 8088, where `GET /state` and `POST /action` live, and a viewer on port 3007 that can be opened at http://localhost:3007 to watch the bot.

```bash
node bot.js &
```